# How to shorten a Claude agent's final answer to cut cost

The final-answer instruction in an agent's prompt controls how many output tokens it writes at the end. Anthropic tested three formats on a job that triages 20 issues, using Claude Sonnet 5 with prompt caching on, three runs per format.

**1. Look at what you ask for now.** The original instruction requested two lines: a label and a summary of one or two sentences.

**2. Replace it with one fixed line.** Use closed lists, a word limit, and a stop instruction. The tested wording was:

```text
4. Finish with exactly one line in this form: DECISION | LABEL | REASON where DECISION is one of: triage-now, needs-info, close-duplicate; LABEL is one of: bug-confirmed, needs-more-info, duplicate-candidate, feature-request, upstream-issue, perf, ui-polish; REASON is one clause under 15 words. Output nothing after that line.
```

Against the two-line version, output tokens dropped 39% and cost per run dropped 13%.

**3. Know the price of a long format.** A memo with six headed sections (problem summary, evidence, duplicate check, recommended label, next steps, confidence) produced six times the output tokens of the two-line answer. Its cost was 2.8 times that of the one-line answer.

**4. Read the output counts with thinking in mind.** These requests carried no thinking setting, which leaves thinking at the model's default. About half of Claude Sonnet 5's responses included thinking, and those tokens are part of the output-token totals, so the counts cover more than the visible answer.